Code that checks the health of a Claude API telemetry destination, the endpoint that receives the API's OpenTelemetry spans, must look one level deeper after it drops the `anthropic-beta: telemetry-destinations-2026-08-11` header. The beta placed `last_error`, `last_success_at` and `last_error_at` directly under `delivery_health`. Without the header, the paths are `delivery_health.traces.last_error`, `delivery_health.traces.last_success_at` and `delivery_health.traces.last_error_at`. Delete handling needs an edit too: the response to a delete request had a field called `id` in the beta, and that field is now `telemetry_destination_id`.